**Q: We're a Medicare Advantage plan looking at the Prior Authorization Review skill. Are we stuck with whatever letter wording it produces, or can it use our own letters?**

You can supply your own. The Prior Authorization Review skill is a Claude Code skill in Anthropic's anthropics/healthcare repository, built for health insurance payer organizations, and it supports custom templates for prior authorization notification letters. The lookup happens during Subskill 2, called Decision & Notification. At that step the skill automatically searches its notification letter templates folder, and if it finds a template that matches the decision, it uses that template to generate the letter. The skill's recommendations are drafts, and they need review and confirmation by appropriate professionals before they become final decisions.